Three bug reports landed on the desk of a patent-search startup's developer in one week: a summary missing its ending, a session that stopped abruptly, and an agent complaining about an error from a connector. All three involved very large content.

A self-hosted Claude Managed Agents server handles oversized content differently by type:

| Content | What happens | Fix |
| --- | --- | --- |
| Long text in a custom tool result | It is cut without warning. | Return only what the agent needs. |
| Large documents and search results | They can end the session. | Keep them within the model's context window. |
| MCP tool result over 8 MiB | The model reads an error instead of the result. | Stay within the 8 MiB limit. |

The first case is the hardest to notice, because nothing signals that text was dropped.